`/product-legal:cold-start-interview --check-integrations` is a command in the Product Counsel plugin of Anthropic's claude-for-legal repository. It is the plugin's setup command, the cold-start interview, run with an added flag, and it shows which external integrations are available in the user's environment:

```
/product-legal:cold-start-interview --check-integrations
```

The integrations that some plugin features reference, none of them bundled, are document management, launch trackers, eDiscovery, case management and regulatory feeds.